The Owner role in Claude for Government does not come with a seat by itself. Administrative access and Claude usage are granted separately, so an owner can be allowed to manage the organization's users, seats, and settings while having no seat tier. In that state the owner, like anyone without a seat, cannot send messages to Claude until a seat is assigned.